A departing customer of a chemistry-tutoring service still has an unanswered safety inquiry, and the operations engineer wants to shut the account down today and let the customer reply whenever convenient.

A late reply might go unread. For an Enterprise Frontier Safeguards (EFS) customer on Claude Platform, deleting the user profile requires archiving each linked workspace, and archiving detaches the workspace's bucket. After the bucket is detached, Anthropic might not read a response to a Safety Case.

The first step of deletion is therefore to stop every request that carries the customer's user profile ID. Next, the service has the customer respond to open Safety Cases and waits until they close. Archiving comes later, once the cases are closed and files are saved or deleted, and it can't be undone.